The IT lead at an architecture firm sends out a monthly form asking designers how much they use Cowork and what went wrong. Few people answer, and the replies are guesses. Cowork monitoring replaces the form with recorded events. Cowork exports events through OpenTelemetry (OTel), using the OTel logs/events protocol, to a collector that the firm runs. The events give visibility into user prompts, model responses, API requests, tool usage, and errors across the organization.

Monitoring is available for Team and Enterprise plans, and sessions that run on a user's computer need Claude desktop app version 1.1.4173 or later. The IT lead enters the collector's URL in **Organization settings > Data and privacy**, under **Monitoring**. Content such as prompt text, response text, and tool inputs is optional and is chosen through the content capture settings.